Prompt caching on the Claude Platform stores content that is reused across requests, so the model does not reprocess it every time. Anthropic recommends turning it on when the same reference material is sent with every call. A cache hit, meaning a request that reuses the stored content, costs a fraction of the normal input rate, and the exact price differs by model.